No beta header has to be added when a Python application gives Claude a new operator instruction partway through a conversation. The ordinary `client.messages.create` call of the Anthropic Python SDK, the same one used for basic Claude API requests, carries it as a `{"role": "system", ...}` entry in `messages`, provided the selected model supports that role there. This header-free feature is the mid-conversation system message.